Looking up a Zoom Phone call after it ends relies on two stored identifiers, `call_history_uuid` and `call_element_id`, while real-time events rely on a persisted `call_id`. Events may also be delivered in duplicate, so an integration should retain idempotency logic to handle the repeats. This advice on correlating events and data is step 4 of the Zoom Phone 5-Minute Preflight Runbook, in the phone skill of the Zoom plugin in Anthropic's knowledge-work-plugins repository.